**Creating a whiteboard from a short brief in Claude Code**

A one-line description can become a Claude Whiteboards artifact without leaving Claude Code: typing `/whiteboard a service map of the checkout flow` makes a new whiteboard from that brief. Three conditions apply to the `/whiteboard` skill. Claude Code must be v2.1.323 or newer, artifacts must be available in the session, and the account must have the Whiteboards template. If the command is missing because the organization disabled the template, an Owner is the person who needs to enable it.